**How much faster did campaign optimization get for JAKALA after it brought in Claude agents?**

Anthropic's case study on JAKALA, a data and AI company headquartered in Milan, reports that the campaign-optimization cycle dropped from 5 to 7 working days to under 24 hours. The figure covers client accounts running JAKALA's hybrid agent model, in which Claude-based agents analyze account data, flag anomalies and propose actions while a human pod handles review, approval and execution. Before the change, a complete loop on a complex multi-channel account involved pulling data from 8 to 12 systems, consolidating it by hand in business intelligence tools, running scenarios, building a deck and presenting it to the client.